The hours step of the `quote-build` skill, part of Anthropic's Claude for Manufacturing plugin, reads two kinds of plant record for the top of its four-rung ladder of hour sources. Routings come from the `routings` tab of consolidated dataset v4 or from a routing file. Operation actuals come from the `operation_actuals` tab of dataset v4 or from an actuals file. When routings are absent there is no rung 1, when actuals are absent there is no rung 2, and the skill states the absence for each part.